When a building project closes, a construction-scheduling company removes the whole set of logins that its Claude Managed Agents used for that client. One removal produces a burst of notifications, and the developer wonders whether they are duplicates.

The logins are credentials held in a vault, and both levels have lifecycle webhooks: `vault.created`, `vault.archived` and `vault.deleted` for the vault, and `vault_credential.created`, `vault_credential.archived` and `vault_credential.deleted` for each credential.

Changes to a vault cascade. Deleting it fires `vault.deleted` plus one `vault_credential.deleted` per underlying credential, so a vault with four credentials yields five events. Likewise, `vault_credential.archived` fires whether a credential is archived directly or through archival of its vault.

True duplicates share the same top-level `id`, which is the value to dedupe on. After either deletion event, no object is left to fetch, so the handler treats the event as final.